# Worked example: moving Claude Desktop to a replacement laptop

Dana uses Claude Desktop connected to Claude for Government and wants to carry her data to a new laptop in an exported zip file.

On the old laptop, the **Import & export** page has no **Export…** button. She updates Claude Desktop to the latest version, and the button is still absent. Her administrator turns on **Export and import between computers**, and she exports.

On the new laptop she picks the wrong file and sees "That export was made in another organization". That file wasn't exported in the tenant she's signed in to. She chooses the zip file from her own tenant instead.

Claude Desktop asks whether the file is her own export, and she clicks **Import sessions only** by mistake. Her sessions arrive, but her memory, skills, and project files don't. She still has the zip file, so she removes the import named **Claude Desktop export**, imports the file again, and clicks **Import as my own**. Removal also deletes anything added to the imported sessions since the import, and she had added nothing. Skipping the removal would still have delivered the other data, but conversations or projects from the Claude for Government Web import could have appeared twice.

Finally, some Cowork tasks and Code sessions aren't in the sidebar. She had archived them, so they arrived archived. For the tasks she hovers over **Recents**, clicks **Filter and group recents**, and picks **Status > Archived**. For the sessions she opens the **Code** tab, hovers over the heading above the session list, and clicks **Group and sort**, **View all**, then **Archived**.